Three installers are due this week from a build engineer: a 64-bit one, a 32-bit one and one for ARM laptops. She notices a subfolder called `aomhost` inside the `bin` folder of the Zoom Windows Meeting SDK and wonders whether it belongs in every package.

It depends on the architecture, according to the deployment guide of the Zoom plugin in Anthropic's knowledge-work-plugins GitHub repository. For x64 and ARM64 builds, the `bin/aomhost` directory is removed. For x86, the 32-bit build, the directory stays, and the Microsoft Visual C++ runtime DLLs are copied to both `bin` and `bin/aomhost`.

Her packaging script therefore needs two branches: one deletes `bin/aomhost` for x64 and ARM64, and the other copies the runtime DLLs into both locations for x86. The guide is based on SDK v6.7.2.26830.